A senior planner has seen hundreds of living trusts and knows what most of them say. His new client's trust, though, might leave the lake house to one child outright, and he needs to know what this plan actually provides.

Step 2 of the estate-and-tax-brief skill, in Anthropic's Claude for Financial Advisors plugin, has Claude pull the household's estate plan from the estate platform, for example Wealth.com. It gathers four things: the plan structure, the key documents, document-internal problems and the balance sheet. The structure lists trusts by name and type, such as a revocable living trust or an ILIT, along with what each is supposed to hold and who the plan says inherits what. The plan's intent must come from the plan as the platform reports it, never from what a plan of that kind usually says.